A supervising professor with eight students has back-to-back check-ins on Monday. She knows the law well and wants to see quickly where each case stands and what each student needs from her.

Her students can run `/legal-clinic:status internal`, the internal mode of the `status` skill in the legal-clinic plugin from Anthropic's anthropics/claude-for-legal repository. It writes for the professor and covers five things. The first is procedural posture, meaning where the case is in its life, such as pre-filing, answer filed, discovery or motion pending. Then come what has been done since the last check-in, upcoming deadlines and hearings, issues needing professor input, and the student's assessment. Upcoming items appear in a table:

```markdown
| Date | What | Action needed by |
|---|---|---|
| [date] | [deadline/hearing] | [date] |
```

The template asks that each item under "Needs professor input" be a specific question or decision point.